A blanket retry decorator wraps every background task in a pottery-studio class scheduler written in Python. One task, which renews a studio's Claude credentials, raises the same error on each pass.

The task calls `refresh_connection()` from Anthropic's Linked billing sample (Claude Platform OAuth, beta), and the error is deliberate:

```python
class RefreshOnHoldError(Exception):
    """The refresh token must not be sent again. Don't catch this to try again.

    If new_tokens is set, only the write failed: store those tokens.
    """

    new_tokens: ConnectionTokens | None = None
```

It is named `RefreshOnHoldException` in C#, Java and PHP. Every later call for that customer fails too, and the stored record keeps `on_hold` and `hold_reason` to show why the hold was set. When only the secret-store write failed, `new_tokens` (`newTokens` in TypeScript, Java and PHP; `NewTokens` in C# and Go) holds the tokens that the app should store.